Billing each workspace for its share of Claude expenses, watching token consumption trend from day to day, tuning prompt caching, alerting at a spending threshold and handing finance a CSV file are all jobs built on organization-level usage and cost data. Claude Console organizations can do them with the legacy Usage and Cost API, and the Claude Cookbook (platform.claude.com/cookbook) shows detailed implementations. Where extra grouping and filtering dimensions are needed, or the integration is new, the Usage and Cost Analytics API, in beta, is the one to use.